`/v1/sessions` is one of three endpoints that the data handling status of Claude Managed Agents (beta) covers. The full set is:

- `/v1/agents`
- `/v1/sessions`
- `/v1/environments`

None of the three is eligible for HIPAA. They are also ineligible for zero data retention (ZDR), apart from self-hosted Managed Agents under Legacy ZDR, which is the one excepted case.